**I'm working on the front end for one of the anthropics/commerce-agents demos. Which shared modules deal with rendered components and the event stream, and is there a list of events anywhere?**

Two modules in the `commerce_common` package of Anthropic's anthropics/commerce-agents repository cover this. For presentation, `presentation.py` holds `PresentationComponent`, `PresentationExtension` and `run_presentation`, along with `enrich_partial`, which is for `ui_partial` frames. For the stream, `streaming.py` holds `AgentEvent`, `ToolOutcome` and `to_sse`. The list of events does exist: it is written in the module docstring of `streaming.py`, so open that file to see which events `AgentEvent` covers.